An online bookstore generates blurbs from a Go worker that calls the Claude API. A new code path returns no error, yet every blurb comes back empty. The developer has already rewritten the prompt twice.

The field to check is `MaxTokens` on `anthropic.MessageNewParams`. The Anthropic Go SDK doesn't verify that required body or query fields are set. When `MaxTokens` is left unset, the SDK sends it as `0`, because the zero value of a required primitive field is always serialized. The Claude API can accept that value and return no output, which matches the symptom. Setting the field in every request removes this cause:

```go
message, err := client.Messages.New(context.TODO(), anthropic.MessageNewParams{
	Model:     anthropic.ModelClaudeOpus5_6,
	MaxTokens: 1024,
	Messages: []anthropic.MessageParam{
		anthropic.NewUserMessage(anthropic.NewTextBlock("Write a blurb for a mystery novel.")),
	},
})
```